A construction-scheduling desktop app in C# has a settings screen with boxes for both a key and a token, and it fills both into its Claude API client. The developer upgrading the `Anthropic` package to 13.0.0 needs to decide how that screen should work.

In the C# SDK v13, which uses API version `2026-10-21`, a client has a single credential: `ApiKey`, `AuthToken` or `ClientOptions.Credentials`. Keys and tokens now share the `Authorization` header, whereas v12 sent both, each in its own header. Setting a second credential throws an `ArgumentException`, and `null` doesn't count.

```csharp
// Before: sent both, each in its own header
AnthropicClient client = new() { ApiKey = apiKey, AuthToken = token };

// After: the previous line throws an ArgumentException
AnthropicClient client = new() { AuthToken = token };
```

The screen becomes a choice of one login method.